Putting content into an email that is open in the Zoom Mail composer is done by passing an HTML string from a mail plugin to the Zoom Apps SDK. The markup has to follow Tiptap HTML specifications, a condition noted in the Zoom Mail reference of the partner-built Zoom plugin for Claude. With `sdk` holding the global `window.zoomSdk`, the call is `sdk.insertContentToMailActiveEditor({ html: '<p>...</p>' })`, and the string goes in the `html` field.